**Twenty tool batches, one live reminder**

Sending "the user hasn't heard from you in a while" after each round of tool results would, over a long run, leave a stack of stale copies in the conversation. The harness wants only the newest one in front of the model, and it would rather not remove old messages to get there. The Claude Messages API handles this, on models that support mid-conversation system messages, with a reminder that is rendered for a single turn and is free after that: the turn-scoped system message.